Eligible for zero data retention, abbreviated ZDR, with restrictions applying to Covered Models: that is the data-retention status of the Claude API feature that delivers tool input to the client unbuffered and unvalidated. Developers enable that feature per tool through `eager_input_streaming`, and its name is fine-grained tool streaming.